The `/portfolio-status` skill in Anthropic's litigation-legal plugin states its own limits. It does not make decisions: it surfaces what needs attention, and the user decides priority. It also does not replace a real matter management system (MMS). In the skill's words, "This is a working-memory rollup, not a system of record."